**Q: I keep seeing "dsar-response" mentioned in connection with Anthropic's legal plugins. What is it and what does it actually do?**

dsar-response is a skill in the Privacy Counsel Plugin (privacy-legal), which lives in Anthropic's GitHub repository anthropics/claude-for-legal. DSAR stands for Data Subject Access Request, a request from a person about the data an organization holds on them. The skill also handles deletion, portability and correction requests.

It walks through the request and drafts the response in four stages. It verifies the requester's identity, locates the data system by system, assesses which exemptions apply, and drafts two letters: the acknowledgment and the substantive response. As with everything the plugin produces, the result is a draft for attorney review rather than a legal conclusion.